# `ENABLE_PROMPT_CACHING_1H=1` in Claude Code

`ENABLE_PROMPT_CACHING_1H=1` tells Claude Code to request the one-hour prompt cache time to live (TTL) for both request buckets: the main conversation and everything else. It ranks just above the built-in defaults and below all other controls. `FORCE_PROMPT_CACHING_5M=1`, a bucket's environment variable, a bucket's setting, and a subagent's `cacheTtl` frontmatter value each win over it when they apply.

```bash
export ENABLE_PROMPT_CACHING_1H=1
```